Three weeks after shelving a half-finished data pipeline on her laptop, Hana remembers that her edits to its tracked files were never committed. She wonders whether they survived.

Her work was a local session in the Code tab of Claude Desktop, running in a Git worktree (an isolated copy of the project), and the session was archived. She never discarded anything with **Archive anyway**, and this was not the case of untracked-only files after a pull request that Claude opened had merged. In these remaining cases, the worktree stays on disk with its uncommitted changes.

That lasts only so long: for a local session, Desktop removes the worktree and its changes about 30 days after the session is archived or last opened, whichever is later. To keep her edits, Hana opens the session from her archived sessions and selects **Unarchive**.